Progressive disclosure is how Agent Skills protect the context window and stay composable. At runtime, the model is shown only a skill's metadata: the name and description from the YAML frontmatter of its SKILL.md file. If Claude determines that the skill is needed, it reads the full SKILL.md. Supporting documentation in a `references/` directory is loaded only on demand. Anthropic says this three-tier approach lets an agent be equipped with hundreds of skills without overwhelming its context window.